# Code review: a report built on Anthropic SDK request spans

This Python helper summarizes exported OpenTelemetry spans from the Anthropic SDK. Each item in `spans` is a dict of one span's attributes.

```python
def report(spans):
    attempts = len(spans)
    resent = sum(a["http.request.resend_count"] for a in spans)
    status = [int(a["error.type"]) for a in spans if "error.type" in a]
    return attempts, resent, status
```

**Comment 1: `attempts` is misnamed.** An `anthropic.<resources>.<method>` span, such as `anthropic.files.upload`, covers its whole request with retries included, so the length counts requests. Each later page of a list is a separate request with its own span.

**Comment 2: the lookup raises `KeyError`.** `http.request.resend_count` is the number of times the SDK resent the request, for a retry or any other reason. When nothing was resent, the attribute is absent.

**Comment 3: `int()` fails on most values.** `error.type` is a string. It holds the failed call's error type, such as `rate_limit_error`, and falls back to an HTTP status code such as `502` only when the error response has no error type. Calls that failed in the SDK give `connection_error`, `client_timeout_error`, or `client_error`. A Messages API stream that the server ended early gives `api_error`.

```python
def report(spans):
    requests = len(spans)
    resent = sum(a.get("http.request.resend_count", 0) for a in spans)
    errors = [a["error.type"] for a in spans if "error.type" in a]
    return requests, resent, errors
```

**Follow-ups.** An `anthropic.<resources>.<method>` span has each attribute of the same-named API span only when the SDK has the value, so use `.get()` for those too. To cut span volume, a sampler can use `http.request.method` and `http.route`, which the SDK sets when it starts such a span.